The connected account sets the limit on what Claude Tag can read in a connected tool such as Google Drive, Notion, or Confluence. Claude can reach only what that account can see there. A file the account has no access to is therefore out of reach during a document review requested in Slack. When a document turns out to be missing from a review, ask an admin to share it with the connected account.